One business day to respond and 3 business days to deliver a resolution or an update: that service-level (SLA) expectation fits a ticket where a feature isn't working correctly but the customer can work around it. The trouble touches one user or a small team, causes inconvenience rather than blocking critical work, and comes without urgent escalation from the customer. In the ticket-triage skill of Anthropic's customer-support plugin, a ticket matching this description is rated P3, the Medium priority.